400 `invalid_request_error` is what the Claude API returns when any of its three required parameters is absent: `model`, `max_tokens` or `messages`. The recommended fix for 400 errors is to validate the request structure before sending it. Confirm that `model` is a valid model ID, that `max_tokens` is a positive integer, and that the `messages` array contains at least one entry.